**Design note: how three chat front ends map conversations to Claude Managed Agents sessions**

A chat product built on Claude Managed Agents (beta) has to decide how its conversations relate to sessions. A session is a running agent instance inside an environment, and events are the messages that pass between the application and the agent. Anthropic's chat-app quickstarts split the responsibilities the same way each time. The server-side session owns the agent loop, the transcript and sandboxed tool execution. The chat framework renders the events that the session streams. What differs is how each framework expresses the mapping.

*Vercel's Chat SDK.* In the research analyst app, a browser chat, one conversation corresponds to one persistent session. The reply streams in from that session, and a live feed displays the tool calls as the agent makes them.

*assistant-ui.* The spreadsheet analyst app, composed from assistant-ui primitives, uses the sessions themselves as its thread list. A single reducer takes the session's event log and converts it into the messages and tool cards that the user sees.

*CopilotKit with AG-UI.* The personal finance assistant relies on the AG-UI adapter for Claude Managed Agents, which pairs each chat thread with a managed session. Replies arrive token by token, and custom tools place interactive charts inline among the messages.

For our own design, two points carry over from these apps. A conversation thread maps to a session, and because the session holds the transcript, the front end's task is to turn session events into what appears on screen. The assistant-ui reducer is the example to read for deriving both text messages and tool cards from one event log.